**Q: New to this. If I set effort with a system message in a Claude conversation, is it for one reply only, or does it last? And when does it kick in?**

It lasts. With per-message effort, a Claude API beta, the level in the `system` message's `output_config.effort` starts at a `user` turn with new input. It then stays in effect until a later message changes it, so you don't repeat it each turn.

One exception matters if you use tools. A `user` turn that holds only `tool_result` blocks doesn't count as new input, so it doesn't start the new level. If you set `low` after an assistant turn and the next user turn is only tool results, `low` waits for a user turn with new input.